A developer deciding which part of an Android app should call the Zoom Video SDK has two named options, a session controller or a ViewModel, and the calls are meant to stay inside whichever boundary is used. The UI layer calls that component, and the component calls the SDK. This recommendation is one of the Android design guidelines in the Video SDK skill of the Zoom plugin, a partner-built plugin for Claude hosted in Anthropic's knowledge-work-plugins repository.